An agent in Claude Managed Agents may use built-in tools or MCP tools alongside custom ones, and under the `auto` permission policy a call can pause until someone approves it. The simple synchronous Python streaming loop for custom tools will not answer those pauses as written, since it reacts to `agent.custom_tool_use` events and to no other tool events. Extending it to built-in and MCP tools means adding an `ask` branch for them, which is the code path that answers a call waiting for approval.